It is the last day of the month, and a staff accountant at a landscaping company still has to record wages earned but not yet paid, the monthly share of an insurance premium paid in advance, and an entry for a newly bought truck. The Finance plugin for Claude has a command for this work:

```
/journal-entry
```

The command prepares accruals, fixed asset entries, prepaids and payroll entries with proper debits and credits. Her three items fall under those types: the wages are a payroll accrual, the insurance is a prepaid, and the truck is a fixed asset. She can paste the figures or upload files for it to work from. The plugin's listing says all outputs should be reviewed by qualified financial professionals before use in reporting or filings.